Grace works as a virtual assistant for several small Etsy shops. One owner asks whether a single add-on for Claude could cover thank-you notes, angry customers and listing improvements, and Grace needs a list of what it actually contains.

The Review Replies for Etsy plugin in the Claude marketplace includes five skills, each for a separate task:

- `buyer-follow-ups` shows which buyers are due a message, with the text ready to send.
- `handle-bad-review` answers a negative or unfair review calmly.
- `reply-to-reviews` drafts public replies in the seller's voice and the buyer's language.
- `review-patterns` summarizes praise, complaints and what to fix.
- `use-reviews-in-listing` uses buyers' comments to improve a listing.

Grace can match the owner's three needs to buyer-follow-ups, handle-bad-review and use-reviews-in-listing, all within Review Replies for Etsy.